A microservices team creates a new repository almost every week. Their admin, Rafael, keeps a calendar reminder to open Claude Tag settings each Friday and tick the new ones so Claude can work on them in the team's Slack channel.

One option removes the reminder. When granting GitHub repositories in Claude Tag admin settings, selecting **Every repository in** an account also covers repositories created in that account later. Rafael opens **Organization settings > Claude Tag**, selects **Claude's connectors** under **Claude's access**, opens **GitHub**, and clicks the channel's **Access** column. He selects **Every repository in** the account, confirms with **Connect all**, and clicks **Save changes**.

This option is always **Read and write**, so it can't be set to **Read-only**. Granting repositories requires the **Owner** role or the **Claude Tag Admin** permission.